**I saw an MCP setup where the `client_id` was a web address. Isn't a client ID always a string you get by registering in advance?**

Not always. Model Context Protocol (MCP) authorization builds on the OAuth Client ID Metadata Document specification, IETF draft `draft-ietf-oauth-client-id-metadata-document-00`, which defines client IDs that are URLs. In the OAuth flow for HTTP-based transports, a client identifies itself with either a pre-registered ID or a metadata document.

A few conditions apply to the URL form. The document's `client_id` must be identical to its URL, trailing slash included. The redirect URI in the request must appear in `redirect_uris`. The authorization server must be able to fetch the URL from its own network, and if it keeps a list of trusted client domains, that list must include the URL's host.